Imagine that every session handled by your self-hosted Claude Managed Agents (beta) workers should begin on a fresh filesystem, or carry its own resource limits or network controls. A layout where the claiming worker runs all tool calls in one shared working directory, known as in process, offers weaker isolation than that. Have a poller start a new sandbox for each session it claims instead. That layout is named sandbox per session, and both the `ant` CLI worker and the SDK workers support it.